EFS, the Enterprise Frontier Safeguards beta for eligible organizations, includes both a storage component and a review component. The storage component is customer-owned storage: a bucket that receives Sealed Safety Data, which is the prompts, responses, and model reasoning encrypted in Anthropic's format. The review component puts your own team in charge of Safety Cases, the flagged cases found by automated safety monitoring. Your team takes on this work because EFS keeps Anthropic Human Review off at all times.